One value tied to an app for signing in with Claude (beta) is public and sits on the app's Claude Console page: the client ID. Another value needs protection and is displayed once only, so a developer has to copy it immediately. It belongs on the back end and must stay out of source code. That second value is the client secret, which a confidential client gets by clicking **Create client secret** on the **Client authentication** tab and following the prompts.